`az ad app update` applies two settings to the Microsoft Entra app registration that stands for the Claude API audience, where `APP_ID` is that registration's client ID:

```bash
az ad app update --id "$APP_ID" \
  --identifier-uris "api://$APP_ID" \
  --set api.requestedAccessTokenVersion=2
```

The first option sets the identifier URI, and the second makes Entra issue v2.0 tokens for the audience. Anthropic's Entra federation setup assumes v2.0. A reused registration may emit v1.0 tokens, which have different claim names and values.